**Q: Quick one: how do I handle the baseline comparison of study groups in the anthropics/healthcare FDA protocol template, and what if it doesn't apply to us?**

A: That is Section 9.4.5, Baseline Descriptive Statistics, in the template used by the clinical-trial-protocol skill. Intervention groups should be compared on baseline characteristics, including demographics and laboratory measurements, using descriptive statistics. Discuss the baseline descriptive statistics you plan and indicate whether inferential statistics will be used. Content goes in 9.4.5 if it is applicable to your trial; otherwise you note it as not-applicable.